Reviewing the instructions behind a museum's collection-cataloguing assistant, a new hire finds four problems. One paragraph says "until the spring migration, use the old accession format." The same thing is called an object, an item and a piece. The only example reads "format the entry appropriately." The intake process is one long paragraph.

These instructions are an Agent Skill, a `SKILL.md` file that Claude loads when relevant, and each problem matches a quality check to make before sharing one:

- **No time-sensitive information**, or keep it in an "old patterns" section. The former accession format moves there.
- **Consistent terminology throughout.** The team picks "object" and uses it everywhere.
- **Concrete examples, not abstract ones.** A complete entry for a ceramic bowl replaces the vague sentence.
- **Workflows with clear steps.** Intake becomes a numbered list: read the donor form, assign a number, write the entry, check the fields.